# Recipe: Attaching Structured JSON as an Extra Body Property in Java

**Goal:** add the object `{ "a": [1, 2], "b": [3, 4] }` to a Claude API Messages request as an undocumented body property, using the Anthropic Java SDK.

**Step 1: express the data as a `JsonValue`.** This class, in `com.anthropic.core`, stands for a raw JSON value, and `JsonValue.from(...)` is the most direct way to create it. A Java `Map` turns into a JSON object, as `Map.of("a", 1, "b", 2)` does, and a `List` turns into an array, as `List.of("Hello", "World")` does. Combining them yields arbitrarily nested structures. The same method takes single values too: `null`, a boolean like `true`, a number like `42` or a string like `"Hello World!"`.

**Step 2: put it on the params builder.**

```java
JsonValue complexValue = JsonValue.from(Map.of("a", List.of(1, 2), "b", List.of(3, 4)));

MessageCreateParams params = MessageCreateParams.builder()
    .maxTokens(1024L)
    .addUserMessage("Hello, Claude")
    .model(Model.CLAUDE_OPUS_5_6)
    .putAdditionalBodyProperty("secretProperty", complexValue)
    .build();
```

The name `secretProperty` is a placeholder. Sibling methods on the same builder handle the other parts of a request: `putAdditionalHeader("Secret-Header", "42")` adds an undocumented header, and `putAdditionalQueryParam("secret_query_param", "42")` adds an undocumented query parameter.

**Step 3: confirm the result.** `params._additionalBodyProperties()` exposes the extra body properties on the built object. Its counterparts are `_additionalHeaders()` for headers and `_additionalQueryParams()` for query parameters.

**Warning:** restrict the `putAdditional` methods to trusted input data, for security reasons. Whatever they receive can override a value set by the client, such as a header. When the same name was set on the builder earlier, both values can end up in the outgoing request.